A developer of a podcast show-notes generator sees the number 600 in the team's Anthropic configuration and assumes it makes SPIRE's identity tokens last ten minutes. She also starts writing a timer to log in again before long batch jobs lose access.

Neither step matches how Claude API Workload Identity Federation works. Two tokens are involved: the JWT-SVID, which SPIRE issues to the workload, and the Anthropic access token, which the token exchange returns. The federation rule's setting governs only the second:

```json
"token_lifetime_seconds": 600
```

The JWT-SVID's lifetime is set on the SPIRE side, through `default_jwt_svid_ttl` or an override on a registration entry. The timer is unnecessary too, because the Anthropic SDK refreshes the access token automatically before it expires.